`schwab-as-list-balances` is the only Schwab balance tool that returns an as-of time, and that time is Eastern Time. The Schwab read rules in Anthropic's Claude for Financial Advisors plugin tell Claude to read balances with it even when only one account is involved. Claude carries the as-of time with every balance and position figure. Where a figure has no as-of time, Claude says so, and it never gives today's date in its place.